Uploading a custom Skill is the step that makes your own Agent Skill available in a Claude Platform workspace. The upload can be a zip archive or individual file objects. Each file is identified by the file name attached to it, which is the `;filename=` suffix in cURL and the file name arguments in the SDKs. A zip of a Skill directory named `financial_skill/` is created like this:

```bash
zip -r financial_skill.zip financial_skill/
```